# Which compliance activity type answers your integration question?

The Claude Compliance API endpoint `GET /v1/compliance/activities` accepts an `activity_types[]` filter, which cannot be combined with `exclude_activity_types[]`. Pick the type by the question you are asking.

**"When did Claude Code features become able to act on a GitHub account's repositories through an App?"** Filter on `github_app_installation_linked`. It records that an installation of the Claude GitHub App or the Claude Approvals GitHub App, meaning a GitHub organization or user account where the App is installed, was linked to your organization.

**"When did that route close?"** Use `github_app_installation_unlinked`. After an unlink, the organization's Claude Code features can no longer act on that account's repositories through the installation.

**"Did the list of permitted GitHub accounts change?"** That is `github_app_link_allowlist_updated`. It covers the organization's allowlist of GitHub accounts for the Claude GitHub App being switched on or off, or its accounts being edited. Read `enabled` for the state after the update.

**"Did someone bring a personal token?"** Choose `github_token_import`, which logs a user's attempt to import a personal GitHub access token for use with Claude Code. `result` tells you whether it was imported, rejected or failed, and `source` tells you how it was imported.

**"Was a GitLab instance set up for plugin marketplaces?"** Look for `gitlab_configuration_created`, written when an organization admin creates a self-managed GitLab configuration for syncing plugin marketplaces. It has `gitlab_configuration_id`, plus optional `display_name`, `hostname` and `port`.

**"Was Google Drive enabled?"** Use `claude_gdrive_integration_created`, which records a Google Drive integration being enabled for the organization. Its required `integration_id` is a tagged ID such as "claude_sync_source_01HX...".